**Design note: a Claude-based system for searching and summarizing contracts**

**Goal.** Lawyers ask questions of a large contract collection and read summaries written to the firm's standards. The design has a retrieval layer and an optional customization track.

**Retrieval layer.** The system uses summary indexed documents, an advanced variant of retrieval-augmented generation (RAG), the pattern where relevant material is retrieved for a model to work from. First, Claude generates a concise summary for each contract in the corpus. Second, Claude ranks each summary's relevance to whatever the lawyer asks. This approach was selected because it ranks documents more efficiently and uses less context than traditional RAG methods.

**Customization track.** If summary quality needs to improve beyond what prompt engineering achieves, the team will consider fine-tuning. Fine-tuning means training Claude on a custom dataset aligned with the firm's legal summarization needs, so that it adapts to this use case. The work would proceed in four stages:

1. Identify errors in the summaries Claude produces.
2. Curate a dataset from those cases.
3. Perform fine-tuning on that dataset.
4. Improve iteratively with further examples.

To keep the option open, reviewers will record inadequate summaries as they encounter them, since those records are the input to the first stage.

**Constraint.** Fine-tuning Claude is at present available solely through Amazon Bedrock, so adopting the customization track means doing that work on Bedrock.